**History with or without the stopped reply**

After a safety classifier halts Claude Opus 5.6, an application may keep some of the halted reply in the conversation or keep none of it. That choice decides where the note explaining the stop belongs. With nothing kept, append the note to the end of the most recent `user` message as a `text` block. With some of the reply kept, send the note in a `user` message after it, and put error results first: each tool call that never ran gets its own error `tool_result` block at the start.